`system` is one of the settings stored on a Claude Managed Agents agent object, together with `name`, `model` and `tools`. It takes a string, which becomes the agent's system prompt. With the Anthropic TypeScript SDK it is passed to `client.beta.agents.create()`, in the beta namespace. A session can override it for that session only, through the `agent_with_overrides` form of the session's `agent` field.

```typescript
const agent = await client.beta.agents.create({
  name: "Code Reviewer",
  model: "claude-opus-5-6",
  system: "You are a senior code reviewer.",
  tools: [
    {
      type: "agent_toolset_20260401",
      default_config: { enabled: true, permission_policy: { type: "auto" } },
      configs: [
        { name: "web_fetch", enabled: false },
        { name: "web_search", enabled: false },
      ],
    },
  ],
});
```